A status of 3 means disconnected and a status of 4 means reconnecting in Zoom's Meeting SDK Web Client View, the full-page Zoom meeting interface for web apps. The lower values are 1 while connecting and 2 once connected. An app reads the number from `data.status`, and the Client View skill of the Zoom plugin for Claude names the event that supplies it as `onMeetingStatus`.

```javascript
ZoomMtg.inMeetingServiceListener('onMeetingStatus', (data) => {
  console.log('Status:', data.status);
});
```